Poster proofs at a commercial print shop can run to several hundred megabytes, and the shop wants an agent to check each one against the order sheet. The order app reaches the shop's self-hosted Claude Managed Agents server through a reverse proxy, and the developer has to fill in two fields: maximum body size and maximum request time.

The proofs travel through the Files API, which lets a client upload an image or document once and show it to an agent by ID. On a self-hosted server it's in preview, and it's off until the operator provides a file store. Uploads can be large and slow, so for `POST /v1/files` the proxy must allow 500 MB bodies and 50-minute requests.

Two more settings belong on that route: turn buffering off, and set an idle timeout longer than 10 minutes. Each upload also needs the `self-hosted-files-2026-12-09` beta.